After rolling out a policy against long-lived keys for Claude on Amazon Bedrock, the administrator of a game studio gets a confused message. A dialogue-tools programmer generated a new long-lived key in the console, and now asks why calls with it are refused. The administrator wonders why the key could be created at all.

Both results are expected. The keys are long-term bearer tokens, which AWS calls Amazon Bedrock API keys. The studio attached its policy as a service control policy to its member account in AWS Organizations. It denies `bedrock-mantle:CallWithBearerToken` and `bedrock:CallWithBearerToken` when the token type is `LONG_TERM`. Such a policy blocks using long-term tokens and does not block generating them.

Generation is controlled by separate policies. The Amazon Bedrock User Guide covers them in "Control permissions for generating and using Amazon Bedrock API keys" at https://docs.aws.amazon.com/bedrock/latest/userguide/api-keys-permissions.html, which also has a sample of the Deny policy.